A team may reach Claude through Microsoft Foundry, through Claude Models on Google Cloud in either the Google managed or the Anthropic managed form, through Claude Platform on AWS, through Amazon Bedrock or Amazon Bedrock (bedrock-runtime), or directly through the Claude API. On every one of these, getting a response that follows a developer-supplied JSON schema is a stable capability for supported models. The feature providing it is structured outputs.